A novelist uses Tomasz's story-writing app, which calls the Claude API. She first asked for a comedy, then steered it toward a quiet family drama. Once the app condensed the long chat into a summary, the drama was forgotten and only "help write a comedy" survived.

Tomasz needs the User Intent section from the Claude Cookbook's "Session memory compaction" recipe (Python, `claude-sonnet-4-6`). Compaction swaps a long history for a structured summary called session memory, and User Intent is that summary's first section. Its instruction in the summarization prompt reads:

```
## User Intent
The user's original request and any refinements. Use direct quotes for key requirements.
If the user's goal evolved during the conversation, capture that progression.
```

This asks for three things: the opening request with its later refinements, key requirements in the novelist's own quoted words, and the path from comedy to drama.